An older integration that archives an MCP tunnel's certificate through the Claude Admin API does so with a POST request to a path ending in `/archive`. That beta operation is named Archive Tunnel Certificate, and its full route is:

```
POST /v1/organizations/tunnels/{tunnel_id}/certificates/{certificate_id}/archive
```

Anyone who finds this route in existing code is looking at a deprecated endpoint. Its successor is `/v1/tunnels` on the Claude API, and the Admin API route is due for removal once a migration window has passed.